Tomás is a market analyst on his employer's Claude for Work plan. He researches businesses in many cities and prefers that Claude's web search not take his own whereabouts into account. He assumes that only the IT administrator can change this and is about to file a ticket.

A ticket is unnecessary. On Claude's commercial plans, each team member can disable the use of their individual location data to enhance product features like web search. Tomás opens his own settings and turns it off there. The data in question is the city/region-level location that Claude may derive from his IP address.

Anthropic's mandatory location inference still applies to him afterward. It works at the country/region level, supports security and anti-abuse, and cannot be toggled off.